**The `tools` parameter in the Claude API**

`tools` is the parameter of the Python `client.messages.create()` call that enables Claude to use tools. A tool is a function in the developer's application that Claude can ask to have called. The parameter takes a list of JSON schemas, and each schema describes one available function. In the request below, `get_current_datetime_schema` is a variable holding the JSON schema for a date and time function, `model` holds the model name, and `messages` holds the conversation.

```python
response = client.messages.create(
    model=model,
    max_tokens=1000,
    messages=messages,
    tools=[get_current_datetime_schema],
)
```